**No system prompt, so no caching?**

*Our Claude agent in C# doesn't use `System` at all. It sends tool definitions and messages. Every prompt caching example I find marks a system text block. Are we shut out?*

You aren't. Those examples show one place for the marker, but the Claude C# SDK offers the `CacheControl` property in two more: on a tool definition, as `Tool.CacheControl`, and on the request itself, as the top-level `MessageCreateParams.CacheControl`. Neither is part of a system prompt block.

For the request-level option, add this line to your `MessageCreateParams` initializer:

```csharp
CacheControl = new CacheControlEphemeral(),
```

The same property name appears on `Tool`. After a call, look at `response.Usage.CacheCreationInputTokens` and `response.Usage.CacheReadInputTokens` to verify cache hits.